`anthropic_beta_claude_tag_slack_channel`, the Slack channel resource in Anthropic's Terraform provider, removes its channel from Claude Tag when it is destroyed. There is no way to undo the removal. It deletes the channel's settings, sessions, memory, and other Claude Tag data. The deletion happens even when Terraform didn't set the channel up, as with a channel that was imported later. The resource works through the Claude Tag API, which is in beta and available to Claude Enterprise organizations only.